**`OpenTelemetry` versus `OpenTelemetryRequest` in the Anthropic C# SDK**

`OpenTelemetry` and `OpenTelemetryRequest` have similar names and separate jobs. `OpenTelemetry` is a property assigned while creating an `AnthropicClient`; it sets the content mode for traces or switches spans off. `OpenTelemetryRequest` is an option applied through `client.WithOptions(...)`; it carries a conversation ID for the calls of one conversation.

```csharp
AnthropicClient client = new()
{
    OpenTelemetry = new() { Traces = new() { ContentMode = OpenTelemetryContentMode.Content } },
};

AnthropicClient quietClient = new() { OpenTelemetry = false };

var conversation = client.WithOptions(options => options with
{
    OpenTelemetryRequest = new() { ConversationId = "conv_42" },
});
```